Staying on a global npm 12 install of Claude Code means permitting the postinstall step that npm 12 skips by default. The permission lives in a package list in the user npm config, and saving that list overwrites what was there. Read the existing entries first, keep them in the new value, then reinstall:

```bash
npm config get allow-scripts
npm config set "allow-scripts=@anthropic-ai/claude-code,<package>" --location=user
npm install -g @anthropic-ai/claude-code@latest
```

Here `<package>` stands for an entry already listed; with none, the value is `"allow-scripts=@anthropic-ai/claude-code"`. Users on 12.0.x should move to npm 12.1 or later before saving `allow-scripts`.